Replacing a whole clause is the last resort in a redline, justified only when the counterparty's version is so far from the desired position that small edits would be harder to read than a fresh draft. The transmittal should then disclose it: "We've replaced §8.2 rather than marking it up because the changes were extensive." Smaller edits come first: a word, then a phrase, then a restructured subclause (adding "(a)" and "(b)" to split a compound condition), then a sentence. This ladder comes from the `/ip-clause-review` skill in Anthropic's claude-for-legal repository.